The DCF command in the financial-analysis plugin of Anthropic's anthropics/financial-services repository lists four key outputs to capture from the comparable company analysis (comps) before the discounted cash flow model is built. The median EV/EBITDA multiple informs the exit multiple used for terminal value. The median EV/Revenue multiple serves as a sanity check on the DCF output. Peer growth rates act as a benchmark for revenue projections, and peer margins as a benchmark for margin assumptions.